A finance intern opens a peer comparison sheet and cannot tell what period the revenue covers, what the growth rate is measured against, or whether the figures are thousands or millions.

The output format template of the `/comps` command, the comparable company analysis command in Anthropic's anthropics/financial-services repository, labels each of these. Revenue and EBITDA appear on an LTM (last twelve months) basis, and Growth appears YoY (year over year). The header gives the sector, the companies, an as-of date and the units:

```
[SECTOR] - COMPARABLE COMPANY ANALYSIS
[Company 1] • [Company 2] • [Company 3] • [Company 4]
As of [Date] | All figures in USD Millions
```

Under that header, a revenue figure of 850 reads as USD 850 million.